The data-visualization skill in Anthropic's Data Analyst plugin includes a color rule titled "Avoid red/green only". Its stated reason is that 8% of men are red-green colorblind. In place of a chart that depends solely on red and green, the skill recommends making blue and orange the primary pair of colors.